An intern at a bus route mapping company has one week to let Claude repair the team's data-cleaning scripts, and she asks her mentor what to code on Monday morning.

The mentor points her to Anthropic's text editor tool for the Messages API, which is implemented in four steps:

1. Write helper functions for file operations such as reading, writing and modifying files. Consider adding backup functionality here to recover from mistakes.
2. Create a function that handles Claude's tool calls by command type: `view`, `str_replace`, `create` or `insert`.
3. Add security measures: path validation against directory traversal, backups before changes, graceful error handling and permissions checks.
4. Process Claude's responses by extracting each tool call, running it and returning the result.

Monday therefore goes to the helpers. Designing an input schema is not on the list, since the tool's schema is built into Claude's model.